Four Zoom APIs handle H.323/SIP devices: List all H.323/SIP devices, Create a H.323/SIP device, Update a H.323/SIP device and Delete a H.323/SIP device. In the classic OAuth scope list of the partner-built Zoom plugin for Claude, the whole set appears for a sub account's devices under `h323:master`. For all users' devices the set is split. Listing belongs to `h323:read:admin`, while creating, updating and deleting belong to `h323:write:admin`, which omits the List API even though its description says "View and manage".